**Q: Suppose we're mid-deploy and the new version of our MCP tool asks for a different login than the old one. Won't users have to re-enter everything when their retry hits a new instance?**

They don't have to, under the rolling-upgrade use case in MCP proposal SEP-2322 (Multi Round-Trip Requests, created 2026-02-03). Say the old version asked for `github_login` and `google_login`, and the new one wants `github_login` and `microsoft_login`. When the client's retry reaches the new version, that server returns another incomplete response requesting only `microsoft_login`. It places the `github_login` answer it already received into `requestState`, an opaque string the client echoes back, so the user isn't prompted twice for the same information. The proposal is Final and kept as a record of the accepted design; check the current MCP specification for binding rules.